**Q: I exported `CLAUDE_CODE_SUBAGENT_MODEL=haiku`, but my Claude Code subagent with `model: opus` ignores it. Don't environment variables beat the config file?**

Not in this case. When several places set a subagent's model, Claude Code takes the first it finds in this order:

1. The per-invocation `model` parameter, which Claude can pass as it starts the subagent
2. The `model` field in the subagent's definition, and `inherit` counts as a value here
3. The `CLAUDE_CODE_SUBAGENT_MODEL` environment variable
4. The main conversation's model, or for a nested subagent the model of the subagent that spawned it

Your field sits at step 2 and the variable at step 3, so the field wins. Even `model: inherit` would outrank the variable. Remove the field to let the variable apply, or also set `CLAUDE_CODE_SUBAGENT_MODEL_FORCE` to `1` (Claude Code v2.1.257 or later), which makes Claude Code ignore the field.